**What's the bare minimum I need to write to manage a Workspace with Anthropic's Terraform provider?**

A name. The Anthropic Terraform provider, installed from the source address `anthropics/anthropic` and currently in public beta, manages a Workspace through its `anthropic_workspace` resource. The only required argument on that resource is `name`, a String holding the name of the Workspace.

```terraform
resource "anthropic_workspace" "example_workspace" {
  name = "Workspace Name"
}
```

Six further arguments are optional: `data_residency`, `deletion_protection`, `display_color`, `external_key_id`, `tags` and `user_profile_id`. Because the provider is beta pre-release software, Anthropic warns that there may be breaking changes that require updates to your configuration.